Claude Sonnet 5 uses more tokens per task than Claude Sonnet 4.6 in Anthropic's upgrade measurements on its SWE-bench Pro coding subset, yet it still saves money. The saving comes from Sonnet 5's lower per-token price on the Claude Platform, which more than offsets the extra tokens. Both models ran at their shipped defaults and were counted over 478 problems, with two runs for Sonnet 5 and one for Sonnet 4.6.